`COMPACT_INSTRUCTIONS` is the custom summarization prompt that the Claude Cookbook's Python agentic search harness gives to server-side compaction in the Claude Messages API (beta `compact-2026-01-12`). It makes the summary open with the user's full original question inside `<original_question>` tags, then cover research progress without calling tools, and repeat the final-answer instruction word for word.

```python
COMPACT_INSTRUCTIONS = (
    "Your summary MUST begin by restating the user's ORIGINAL QUESTION "
    "verbatim and in full, wrapped in <original_question> and "
    "</original_question> tags. Then summarize the research progress so "
    "far: key sources found, data extracted, partial answers, and what "
    "remains to be done. Do NOT call any tools. Your summary MUST also "
    "include this instruction verbatim: 'Provide your final answer "
    "wrapped in <result> and </result> tags.'"
)
```